An elevator maintenance company charts tool use across its Claude products. The Claude Duet bar is surprisingly short, and the voice conversations in the same export read as monologues. The developer suspects a pagination bug.

The Compliance API remote session endpoints (Claude Enterprise) return Claude Duet sessions in beta, with `product_surface` set to `claude_duet`, and their transcripts leave content out. The omissions include:

* Claude's side of voice calls
* Memory, internal tools, and many other tools' inputs and results
* Helpline and election information banners
* Claude's earlier turns in a session that was moved from another product

That list is not exhaustive. Paging until `next_page` is `null` is still necessary, but it won't bring this content back. The chart should mark `claude_duet` figures as partial and keep them out of direct comparisons with other products.